**Where to look for the record of a member sign-out in Claude Enterprise**

The Admin API can sign a member of a Claude Enterprise (claude.ai) organization out everywhere without removing them. This capability is in beta. Two places can hold the record afterward, and they differ in what they show.

**You want a list of finished sign-outs.** Use the audit log export, which owners download in claude.ai. Every sign-out request that completes is logged there as `org_user_trusted_devices_revoked`.

**You want to include sign-outs done on the Members page.** Search for the same event name. The **Sign out everywhere** action records `org_user_trusted_devices_revoked` too, so one event type covers both the manual action and the API request.

**You want to know how much was ended.** Use the Activity Feed, which applies only if the organization has the Compliance API. Its entry includes counts of the sessions and trusted devices that the request ended. A trusted device is a browser, computer or phone that the person registered as trusted for sensitive actions.

**You suspect that a request stopped partway.** Only the Activity Feed shows this case, with `completed` set to `false`. The audit log omits the interrupted request entirely. A missing audit log entry therefore does not prove that nothing was ended. After a 503 response, for example, whatever was already ended stays ended, and sending the request again ends the rest.